**When adding or removing a tenant administrator has no effect**

After several additions or removals, a Claude for Government tenant administrator may find that a further attempt leaves everything as it was and that the **Admins** page gives a time for retrying. That is the frequency limit introduced in release 2026.11.19.1. When one administrator does add or remove another, the tenant's administrators hear about it by email, a notification that the same release introduced.